An unread response file is the risk of swapping or removing a bucket too early. In the Enterprise Frontier Safeguards (EFS) beta, Anthropic might never read that file once a workspace's customer-owned Amazon S3 bucket has already been replaced or taken away. A team planning such a change should therefore look for pending items on the workspace, answer them and hold off until they are closed. Those pending items are the workspace's open Safety Cases.